No error tool result shows up at first when a call to a wrapped MCP server hangs and the MCP client was given no timeout. On a self-hosted worker for Claude Managed Agents, which is in beta, the call stays hung until a fallback time limit runs out, and only at that moment does it turn into an error tool result. That fallback limit is called the backstop. For Python and Go it is the worker's tool call limit, and for TypeScript it is the MCP SDK's default request timeout.